**`SDKError` codes in the Zoom Meeting SDK for Windows**

`SDKError` is the error-code type that many Zoom Meeting SDK methods return on Windows. The Zoom plugin's Windows reference (Anthropic's knowledge-work-plugins repository) lists twelve codes:

- `SDKERR_SUCCESS`: success
- `SDKERR_INVALID_PARAMETER`: invalid parameter
- `SDKERR_UNINITIALIZE`: SDK not initialized
- `SDKERR_UNAUTHENTICATION`: not authenticated
- `SDKERR_NO_PERMISSION`: no permission
- `SDKERR_NO_AUDIODEVICE_ISFOUND`: no audio device
- `SDKERR_NO_VIDEODEVICE_ISFOUND`: no video device
- `SDKERR_INTERNAL_ERROR`: internal error
- `SDKERR_SERVICE_FAILED`: service failed
- `SDKERR_MEMORY_FAILED`: memory allocation failed
- `SDKERR_TOO_FREQUENT_CALL`: API called too frequently
- `SDKERR_WRONG_USAGE`: wrong API usage